Error 4709, "Redirect URI mismatch", is the #1 Zoom OAuth error according to the zoom-oauth skill in the partner-built Zoom plugin (anthropics/knowledge-work-plugins). The skill stresses that the redirect URI must match exactly. A trailing slash counts, so `/callback` ≠ `/callback/`. The protocol counts, so `http://` ≠ `https://`. The port counts too, so `:3000` ≠ `:3001`. Its troubleshooting page for this error is `troubleshooting/redirect-uri-issues.md`.